**The assistant-ui Managed Agents quickstart's own code and its license**

`app/`, `lib/`, `setup/` and `components/tool-uis/` are listed in the NOTICE.md of the assistant-ui × Claude Managed Agents quickstart as the quickstart's own code. That code follows the license at the root of the anthropics/claude-quickstarts repository. One file inside `lib/` is listed elsewhere in the same notice: `lib/utils.ts` appears among the assistant-ui copy-in components, the third-party files copied into the app and distributed under the MIT license.